A security lead notices that an engineer changed a code-scanning project that the engineer doesn't own, and she wants to know what gave him the right. The Compliance API activity feed, `GET /v1/compliance/activities`, answers this. Several Claude Code Security activities, including project updates and visibility changes, carry an optional `access_via` field recording how the actor was authorized:

- `"owner"`: the scan project's owner.
- `"member"`: an individually added member.
- `"organization_share"`: the project is shared with the actor's organization.
- `"organization_admin"`: an administrator of the organization's security scanning.
- `"organization_capability"`: one of the organization's all-projects capabilities, such as "Manage all projects", which apply to every project in their workspace.
- `"unspecified"`.

The field can be null or missing. It is absent when no project relationship was involved, and events recorded before its introduction omit it.